A backend developer is writing an internal admin tool and wants a button labeled "Test key" next to each customer-held encryption key his company has configured with Anthropic. He knows the key IDs but not which route or HTTP method the button should call.

The route he needs is Validate External Key, in the beta organization API of the Claude API. It is a `POST` request, and the key's ID goes in the path:

```
POST /v1/organizations/external_keys/{external_key_id}/validate
```

His button substitutes the External Key's ID for `{external_key_id}` and sends the request to `https://api.anthropic.com`. The curl example for this endpoint sends no body and sets `Content-Length: 0`. Anthropic then checks the key config against the customer's KMS (key management service) and returns a `status` of `success` or `failure`, which the tool can show beside the button.